The correlation table in the On-Call Kit's deploy-rollout reference, which maps pairs of observations to a usual cause and a next step, includes a row on puzzling 403 errors. If a receiver returns 403 on a call that "has the right permissions", and the caller authenticates through a proxy or impersonation hop, the receiver usually sees the last hop's identity instead of the originator's. The prescribed response is to pull the receiver's auth log, read the identity that actually arrives, and fix the grant for that principal, scoped to the one path it needs.